Nine schools in an education trust each have a Claude organization linked under one parent. The developer of the trust's operations portal drafts nine emails, planning to ask every head of IT for a credential.

The emails can stay unsent. In the Compliance API, a Compliance Access Key (`sk-ant-api01-...`) that covers the parent organization returns data from every linked organization underneath it, so a single key reaches the entire tree.

To see that tree, call List organizations, `GET https://api.anthropic.com/v1/compliance/organizations`, with a key that has the `read:compliance_org_data` scope. The endpoint returns every organization that the key covers, sorted by `created_at` ascending, which puts the oldest first. If `has_more` is `true`, more organizations remain, and the portal passes `next_page` back unchanged as the `page` query parameter. Admin API keys are refused with 403 Forbidden.